**Support thread: "I added her, so why was she turned away?"**

This fictional exchange concerns a Linked billing app. Linked billing is a Claude API beta in which a person links their organization to an app and that organization pays for the requests billed to it.

**Kwame:** Our app isn't live yet. Lena tried to link, the approval page refused her, and our handler logged `access_denied` when she came back. I put `lena+qa@example.com` on the list this morning.

**Ines:** Before an app is live, the approval page turns away anyone who isn't on its **Test users** list, and the app receives `access_denied` if that person returns to it. What address does her Claude account use?

**Kwame:** `Lena@example.com`, with a capital L. Is the capital the problem?

**Ines:** No, letter case is ignored. The `+qa` part is the problem. The entry has to match the account's address exactly, so the plus alias counts as a different address.

**Kwame:** Where do I fix it? I've lost the page.

**Ines:** In the Claude Console, open the app from the OAuth apps page (https://platform.claude.com/customers/oauth-apps). On the **Settings** tab, look under **Who can link** for **Test users**. Enter `lena@example.com`, click **Add**, and then click **Save changes**.

**Kwame:** Can I add her whole team of twelve while I'm there?

**Ines:** Not all of them. The list holds up to 10 people, and each app keeps its own list.

**Kwame:** Anything to tell Lena before she retries?

**Ines:** She'll need to set a monthly spend cap of $50 USD or less. That applies to every person who links while the app isn't live.